Priya organizes outdoor events and writes Go in her spare time. Every week she copies storm warnings and forecasts from a weather site into her chats with Claude, and she would rather have Claude fetch them itself.

What fits is a Model Context Protocol (MCP) server, a program that offers tools, meaning functions the LLM can call with the user's approval. The Go version of the MCP "Build an MCP server" tutorial walks through exactly this kind of project. It builds a weather server exposing two tools, `get_alerts` and `get_forecast`, which draw their data from the National Weather Service API. The finished server is connected to a host, Claude for Desktop, although MCP servers can connect to any client. The tutorial expects Priya to be familiar with Go and with LLMs like Claude. Its complete code is at https://github.com/modelcontextprotocol/quickstart-resources/tree/main/weather-server-go.